Two of the three subagents in the deep-analysis step of `modernize-assess` (code-modernization plugin for Claude Code) report on debt and security. A `legacy-analyst` looks for dead code, deprecated APIs, duplication, god objects, missing error handling and hardcoded config, and returns the top 10 items by remediation value, each with file:line and credential values masked. The `security-auditor` scans for injection, auth weaknesses, hardcoded secrets, vulnerable dependencies and missing input validation. Its output is a CWE-tagged table with file:line and severity, where each credential appears as file:line plus a 2–4 character preview, never the value.